**Does a subagent need some flag or its own `multiagent` block to be spawnable? I keep looking for one.**

No. In a two-tier research setup on Claude Managed Agents (beta), only the lead carries `multiagent`. The worker is an ordinary agent with `name`, `description`, `model`, `system` and `tools`. Create it first so that its ID can go in the lead's roster, the list of agents the lead may delegate to:

```python
worker = client.beta.agents.create(
    name="Web researcher",
    description="Fast, low-cost, read-only researcher.",
    model="claude-haiku-5-5",
    system="Answer exactly the question you are given.",
    tools=[{
        "type": "agent_toolset_20260401",
        "default_config": {"enabled": False, "permission_policy": {"type": "auto"}},
        "configs": [{"name": n, "enabled": True}
                    for n in ("read", "glob", "grep", "web_fetch", "web_search")],
    }],
)
```

The lead comes second, also through the Python SDK's `client.beta.agents.create`, with `model="claude-opus-5-6"` and a `multiagent` block that lists `worker.id` under `predefined_agents`.